**Do I need a special first call before my Python loop to start cache diagnostics?**

No, one loop handles every turn. Cache diagnostics compares each Claude API request with the response named in `previous_message_id`. Initialise `prev_id` to `None`, which is sent as the `null` that opts in on turn one. After each call, append the assistant's content and overwrite `prev_id` with the new `id`, so the next request is compared with the latest response. Keep `system` constant and send `cache_control` each time.

```python
client = anthropic.Anthropic()
SYSTEM = "You are an AI assistant analyzing a large document. <document>...</document>"

messages = []
prev_id = None

for text in ["Summarize section 1.", "Now section 2.", "Now section 3."]:
    messages.append({"role": "user", "content": text})
    response = client.beta.messages.create(
        model="claude-opus-5-6",
        max_tokens=1024,
        cache_control={"type": "ephemeral"},
        system=SYSTEM,
        messages=messages,
        diagnostics={"previous_message_id": prev_id},
    )
    messages.append({"role": "assistant", "content": response.content})
    prev_id = response.id
```